**My lazy-auth MCP connector returns 500 on every tool when a bad token comes in, even public ones. Why doesn't Claude just ask the user to log in?**

Your token check is probably throwing. With lazy authentication, an MCP server lets Claude call public tools before sign-in and gates only the protected ones. In the TypeScript Express example server, the check runs on every `POST /mcp` request, ahead of the gate:

```ts
const token = extractBearer(req);
const authed = await isTokenValid(token);
```

If `isTokenValid()` throws, the example answers `500`, public tools included. Claude starts sign-in only on a `401`, so a `500` produces no prompt. Make the function return `false` for every token that fails verification, and have it refuse tokens that were issued for another service.